**The `anthropic-beta` header in a capture**

`anthropic-beta` is the one HTTP header that belongs in a preserved-thinking capture, a recording of Claude API requests used to find edits that invalidate `thinking` blocks on models such as Claude Sonnet 5.5. Store it together with the request body and nothing more. In particular, `x-api-key` and `Authorization` must never be recorded. The replay probe, `drop_block_probe.py`, reads only the body and that header, and it issues a warning if a capture carries a credential.